Someone who wants phone calls made for them through Claude needs a way to connect their phone number to it. The Claude marketplace carries a plugin built for that job. Once the number is connected, the user can ask Claude for a call and have it made on their behalf. That plugin is called Popcorn, and its listing is found at claude.com/marketplace/plugins/popcorn-mcp.